How much more will a used-car marketplace pay if its listing classifier moves from Claude Haiku 4.5 to Claude Sonnet 5.6? The developer multiplied last month's token count by the new rate, then noticed that the first Messages API test request came back as a 400 error.

The cost estimate misses one factor. The price per token on Claude Sonnet 5.6 is higher than on Claude Haiku 4.5, and the same text also produces about 30 percent more tokens, so last month's count is too low.

The error most likely comes from a setting that Claude Sonnet 5.6 rejects. Thinking budgets, sampling parameters (`temperature`, `top_p`, `top_k`), prefill (ending `messages` with a partly written assistant turn) and forced tool use (`any` or `tool`) all return errors. The developer removes whichever ones the classifier sends. Thinking is always on in Claude Sonnet 5.6, even though the classifier never asks for it.